Ski patrol and lift staff at a mountain resort ask Claude about lift status through tools the resort hosts. Those tools are reached from a Kubernetes cluster in the main lodge, and the developer has a second cluster at the base village. She assumes a second location means a second, separate link to Claude.

Claude Enterprise doesn't require that. One MCP tunnel, the link that carries requests to the resort's MCP (Model Context Protocol) servers, can run on several clusters or hosts. Each cluster or host gets its own install of the tunnel stack, while the tunnel remains a single tunnel. She adds the base village cluster as another install with the Helm chart. A Docker Compose host can be added as an install in a similar way. Across all installs, the tunnel runs three tunnel clients at most.